**My system prompt is a string, so where does the cache marker attach?**

*We pass a very long style guide as `System = styleGuide` in the Claude C# SDK. I'd like prompt caching on it, but a string has no properties to set. What's the trick?*

Turn the string into a text block. `System` also accepts a `List<TextBlockParam>`, and each `TextBlockParam` has a `CacheControl` property that marks it for prompt caching:

```csharp
System = new List<TextBlockParam> {
    new() {
        Text = styleGuide,
        CacheControl = new CacheControlEphemeral(),
    },
},
```

Write `new List<TextBlockParam>` exactly as shown, even for a single block. The implicit conversion to `MessageCreateParamsSystem`, the union type behind `System`, works from that concrete list type, and an array literal in the same spot will not convert. Afterwards, `response.Usage.CacheReadInputTokens` shows whether requests are hitting the cache.